An organization that wants to see how far its members have progressed in Claude Academy courses can get that information through the Claude API. The data comes as Academy Enrollments, each pairing a single member with a single course and showing that member's progress in it. They are retrieved with this request:

```
GET /v1/organizations/academy/enrollments
```

Within the Claude API's Organization endpoints, the operation is named List Academy Enrollments.